`claude-opus-5-6` and `claude-sonnet-5-6` are model identifiers that the Anthropic TypeScript SDK added in version 1.24.0, released on 2026-12-21. Three other API additions came in the same version: the `schema_enforcement_failed` stop reason, thinking titles, which were marked as beta, and the `cmek_not_approved` error code, which was added to message creation.